Order matters when a client chooses how to react to a failed project delete, because only the first matching case counts. An `x-should-retry: false` header is checked first and ends the retries. Next come timeouts and 5xx responses, which call for another attempt with backoff. Last is 429, which means waiting `retry-after` seconds or longer before trying again, and backing off on repeats. Claude Enterprise organizations use this sequence for any non-200 result from the Compliance API's Delete project endpoint on a project in claude.ai's new projects experience.